Ending up with the node's service account is the risk when a proxy pod runs in GKE with no identity mapping of its own. The fix is Workload Identity, configured for the Kubernetes service account of Claude Code's self-hosted Agent Proxy, which lets the proxy use that account's identity. On a plain Google Cloud VM, the attached service account plays the same part. The metadata server supplies the identity in both cases, and this lookup applies as long as `GOOGLE_APPLICATION_CREDENTIALS` is not set.